**What does `state` mean in the Compliance Settings object?**

It tells you whether the Compliance API is enabled for your organization. In the Compliance Settings returned by the Claude API's `POST /v1/organizations/compliance_settings` endpoint, a `state` of `{"type": "enabled"}` means the Compliance API is on, and `{"type": "disabled"}` means it is off. This response shows an organization with the Compliance API enabled:

```json
{
  "state": {
    "type": "enabled"
  },
  "type": "compliance_settings"
}
```

The request body uses the same name for the state you want, so you send `state` to change the setting and read `state` in the response to see the result.